A backend engineer at a small accounting firm copied the OAuth-protected MCP example server from the authorization tutorial for protocol version 2026-07-28. It still points at `auth.example.com`, and he wonders which placeholders tie it to his company's login service.

Two values name the authorization server, the service that authenticates users and issues tokens. `ISSUER` must hold the exact `issuer` value found in that server's metadata document, so he should copy it from the document rather than type it from memory. `METADATA_URL` must hold the URL where the metadata is published. In TypeScript the placeholders look like this:

```typescript
const ISSUER = "https://auth.example.com";
const METADATA_URL =
  "https://auth.example.com/.well-known/oauth-authorization-server";
```

The Python example uses the same two names. A colleague working from the C# example will find them spelled `issuer` and `metadataUrl` instead.